**I'm reading through the toml 0.10.2 example in anthropics/code-migration-kit-with-claude-code. The inventory row for encoder.py:197 said the code "misbehaves identically" in both languages, so I assume that spot could be translated with no special handling?**

No, skeptic round 1 of the inventory audit marked that claim FALSE. The two languages behave differently there: Python raises a `TypeError` at line 188 of `encoder.py`, while a JavaScript `for...in` loop silently does nothing. An error in the original therefore becomes a quiet no-op in the port. The audit notes from this Python-to-TypeScript migration concluded that the divergence must carry a `TODO(port)` marker in the translation. The row as a whole remained among the 20 of 20 confirmed; the correction was to its evidence.